**`DiscoverRequest` and `DiscoverResult`**

`DiscoverRequest` and `DiscoverResult` are the TypeScript schemas of the `server/discover` RPC in SEP-2575, the Model Context Protocol (MCP) proposal created 2025-06-18 and now kept as a historical record behind the current specification. The request names the method and may include empty `params`. The result lists versions, from which the client should pick one for subsequent requests, along with capabilities, server implementation details and optional instructions.

```ts
export interface DiscoverRequest extends Request {
  method: "server/discover";
  params?: {};
}

export interface DiscoverResult extends Result {
  supportedVersions: string[];
  capabilities: ServerCapabilities;
  serverInfo: Implementation;
  instructions?: string;
}
```